When the Claude API rejects a request combining an older code execution tool with web search or web fetch at `_20260209` or later, two fixes exist. One is upgrading to `code_execution_20260120` or a later version. The other is dropping the tool, since these web tool versions get code execution provisioned automatically, in one container that both share. They need it for filtering search results through internally run code, a feature known as dynamic filtering.